**Reconnect for managed MCP servers in Claude Desktop**

**Reconnect** is what Claude Desktop shows when a user's sign-in to a managed MCP server no longer works. It appears when the authorization server rejects the refresh token or the client, with errors such as `invalid_grant` or `invalid_client`. It also appears when an access token from a browser sign-in expires and no refresh token exists. Configuration changes can require a new sign-in as well: after an administrator edits the entry's `url` or `oauth.scope`, users have to sign in again.